A `404` from `GET /v1/compliance/transparency_log/inclusion` means the latest published checkpoint of the Access Transparency log (beta) does not cover the supplied position. For an index read off a served event, this is transient: a covering checkpoint is published shortly, so retry after a short delay. Other uncovered positions, such as an index the Activity Feed never served, receive the same `404` with no promise of ever being covered. The response does not say which case applies.